**Giving members their plugin back before the fix is ready**

Members do not have to wait for corrected files when a content scan withholds their plugin, provided the organization owns it and it sits in a `manual` marketplace. Find an earlier version that its scan does not withhold, and serve that one in the meantime. In the Plugins API you do this by pointing `served_version_id` at the earlier version, which also pins the plugin for good. The second step comes once the corrected version scans as `pass` or `warn`: update `served_version_id` to that version.